**How does the loop know when Claude is finished? And is `pause_turn` a final answer?**

The Python orchestration-mode example for the Claude API, an agent that fans work out to subagents, treats `pause_turn` as a cue to call again. After each request, its main loop records the reply as an assistant message and checks `stop_reason`:

```python
self.messages.append({"role": "assistant", "content": response.content})

if response.stop_reason == "pause_turn":
    continue
calls = any(block.type == "tool_use" for block in response.content)
if response.stop_reason not in ("tool_use", "max_tokens") or not calls:
    text = "".join(
        block.text for block in response.content if block.type == "text"
    )
    return text
```

Past the pause check, either of two conditions ends the turn with the joined text blocks: no `tool_use` block is present, or the stop reason is something other than `tool_use` and `max_tokens`.